Connection failures greet a developer at a board-game publisher who is rotating the credential for rules-checking workers. She copied a command that points at her own laptop, but she closed the terminal that held the tunnel to the cluster.

The `cma-server-admin` CLI of self-hosted Claude Managed Agents on Kubernetes finds the server through `-base-url`. The address `http://127.0.0.1:8400` relies on the port-forward, which has to keep running in one terminal while the commands run in another:

```bash
echo "$ANTHROPIC_API_KEY" | ./cma-server-admin mint-key \
  -base-url http://127.0.0.1:8400 -env env_01595EKxaaTTGwwY3kyXdtbs -key-file -
```

She can restart the port-forward. Alternatively, if she reaches the server at another address, she passes that address as `-base-url` and needs no port-forward at all. Either way, `-env` takes the ID of the environment that the key is for, and `ANTHROPIC_API_KEY` holds the server API key.